Writing style guides from earlier versions of Claude for Outlook (Claude for M365) were built without asking. When the chat pane finds such a guide and can tell that it is the current user's, it asks whether to use or delete it, and reads nothing either way. A guide it cannot attribute, such as one whose Voice pattern or Notes lines the user edited, stays in the Writing style field and is not sent, and Settings says so. If the user has removed enough of the guide's labelled lines, the remainder counts as the user's own text and is sent with chat requests.